Once a Zoom meeting's recordings have been uploaded successfully to storage such as S3, the copies in the Zoom cloud can be removed. According to the Zoom plugin's Recording Download Pipeline guide, this takes an HTTP DELETE request to `https://api.zoom.us/v2/meetings/{encodedUuid}/recordings`, where `encodedUuid` is the URL-encoded meeting UUID. The request is authorized with this header:

```javascript
headers: { 'Authorization': `Bearer ${accessToken}` }
```

The guide issues the call through `axios.delete` inside a function named `deleteZoomRecording`.